**Q: I assumed that when a TRES reconciliation gap is negative, the plug gets sent with a negative amount. Is that how it works?**

That isn't how the `tres-recon-gaps` skill does it. This skill in the TRES Finance plugin for Claude Code sends the absolute value of the gap as `amount` and carries the sign in `direction`. For a one-time plug through the `createPlug` mutation, it uses these values:

| Field | Value |
|---|---|
| `amount` | `Math.abs(gap)` |
| `direction` | `gap > 0 ? "INFLOW" : "OUTFLOW"` |
| `hash` | `plug_<assetId>_<walletId>_<timestamp_ms>` |
| `timestamp` | `new Date().toISOString()` |

A negative gap therefore becomes a positive amount marked `OUTFLOW`, and a positive gap is marked `INFLOW`. The hash joins the asset ID, wallet ID and a millisecond timestamp, while `timestamp` holds the current time as an ISO string.